Lena is building a support assistant for an app that launches next month. Her prompt has a slot for the customer's message, but with no customers yet, she has no messages to put in it.

The Claude Cookbook notebook "Generate synthetic test data for your prompt template" (August 16, 2024) suggests having Claude make the values up. It names two cases where this fits: when you have no real-life values to substitute into the template, and when you have some but aren't allowed to test on them for privacy reasons. Lena is in the first case.

She writes the slot as a variable, a placeholder in double curly braces such as `{{customer_message}}`. The Python notebook extracts that name and calls the Claude API, with the model set to `claude-sonnet-5-5`, to produce a full value for it. Each generated message becomes a test case for her prompt.